**Q: I used to start a line with # in Claude Code to save a quick memory. I suspect that shortcut was taken out at some point. Was it?**

It was. Claude Code 2.0.70 removed the # shortcut for quick memory entry. The replacement is to tell Claude to edit your CLAUDE.md file, so you state in ordinary language what you want recorded and ask Claude to add it there.

Version 2.0.70 also listed a change involving memory in a different sense: it improved memory usage by 3x for large conversations. That item is a performance improvement, separate from the removal of the # shortcut.